# Runbook: spot-checking Managed Agents version history from a terminal

**Purpose.** Confirm which versions exist for Claude Managed Agents agents, using the Anthropic CLI `ant` and its `beta:` subcommands.

**Step 1. Pick agents.** A list command with `--transform id -r` emits bare IDs, one on each line. List endpoints auto-paginate, so bound the total with `--max-items N`; no pipe through `head` is needed.

```sh
FIRST=$(ant beta:agents list --transform id -r --max-items 1)
```

**Step 2. Print the history.** The versions subcommand takes the agent's ID. The transform keeps two fields, and `--format jsonl` writes one JSON object per line.

```sh
ant beta:agents:versions list --agent-id "$FIRST" --transform '{version,created_at}' --format jsonl
```

**Step 3. Widen the check.** Line-per-ID output feeds `xargs` directly. This covers five agents:

```sh
ant beta:agents list --transform id -r --max-items 5 \
  | xargs -n1 ant beta:agents:versions list --transform '{version,created_at}' --format jsonl --agent-id
```

**Step 4. Diagnose a failing ID.** `--transform-error` does for an error response what `--transform` does for a successful one: it takes a path and extracts that field. With `-r`, the message is bare.

```sh
ant beta:agents retrieve --agent-id bogus --transform-error error.message -r
```

**Step 5. Look in the right place for the output.**

| Part of a failed request | Before `ant` 2.17.0 | From `ant` 2.17.0 |
|---|---|---|
| Method, URL, status | stderr | stderr |
| Error message | stdout | stderr |

When stdout is saved to a file, an `ant` older than 2.17.0 mixes error messages into that file, whereas 2.17.0 and later keep them on stderr with the request details.